A real-estate listings company notices that the object count in the Amazon S3 bucket attached to its Claude workspace keeps creeping up. The developer expected everything to age out.

In customer-owned storage for Enterprise Frontier Safeguards (EFS, in beta), some objects persist because the setup files contain no lifecycle rule that deletes them. Three prefixes can explain the growth:

- **`slab/`:** Anthropic searches each day's objects for ones to delete, but it does so for a limited number of days only. Whatever it hasn't deleted by then remains.
- **`slab-manifest/`:** these objects accumulate, since Anthropic's software never deletes them.
- **`media/`:** a write that was interrupted or repeated can leave objects Anthropic has stopped tracking. They remain encrypted. A monthly cleanup searches for them and may still leave them behind.

While a workspace uses the bucket, the developer should leave these leftovers alone. If the company can't keep them, it should contact its Anthropic account team.